**Writing a parser for Compliance API session transcripts. What should I expect never to be in there?**

Don't write handlers for thinking blocks or tool definitions. No transcript includes them, whether it comes from a local session (on a user's machine) or a remote one (in the cloud). Tool calls and their results do appear, along with user prompts and assistant text.

Some sessions are missing entirely: any session for which zero data retention is in effect is excluded.

Local sessions have one more limit. They are captured only as their requests reach the Claude API, so anything that happens on the device without reaching the API is absent. A local transcript shows what Claude was asked and what it returned.